After the festival season, an events company removes forty temporary planners from Claude. Months later a developer still finds their seating-chart and vendor helpers in the inventory, even for people whose accounts were deleted.

This is expected in a Claude Enterprise organization. Removing a member does not remove the plugins in their personal marketplace, the container that holds a member's own plugins. Those plugins stay in the Plugins API inventory under the member's `user_id`, and they can stay after the account is deleted, so account deletion is not a cleanup method.

The developer lists each planner's plugins with `GET /v1/organizations/plugins` and the `owner_user_id` filter, which still finds them. Files worth reviewing come from `GET /v1/organizations/plugins/{plugin_id}/versions/{version}/content`. The rest go with `DELETE /v1/organizations/plugins/{plugin_id}`, which needs `write:plugins` and works on a member's plugin when its marketplace source is `manual`.